**The setup token option for MCP tunnel certificates**

The setup token option lets the setup component of a Claude Enterprise MCP tunnel create the certificates, using a token from an Owner and the tunnel certificate API, which is in beta. On Docker Compose, run this from the deployment directory and paste the token at the prompt:

```bash
(
  printf 'Setup token: '; read -rs API_TOKEN; echo
  export API_TOKEN
  docker compose run --rm -T -e API_TOKEN setup </dev/null
)
```

Setup writes its certificate authority (CA) and the proxy's server certificate to `data/`. If a CA is already there, setup keeps it.